The charter of the Model Context Protocol (MCP) Tool Annotations Interest Group includes an open question about how tool annotations should interact with three kinds of requirements: trust, security and human-in-the-loop. No answer is given there. The topic touches the Security Interest Group as well, because the draft proposal SEP-1913, Trust and Sensitivity Annotations, spans the interests of both groups. Tool annotations are hints such as `readOnlyHint` and `destructiveHint`.